**The Billing Documents of a Claude Team Plan**

An organization that buys a Claude Team plan directly on the web can receive four kinds of billing documents from Anthropic: subscription invoices, seat change invoices, usage credit receipts and credit notes. Each one answers to a different event.

The subscription invoice is the recurring one. It is issued when a billing cycle begins, which happens every month or once a year according to the plan's billing interval, and it covers the seats that are on the plan at that moment. Each seat is charged at its full price. A monthly plan pays the monthly seat price multiplied by the seat count. An annual plan pays the monthly seat price multiplied by 12 and then by the seat count.

Seat change invoices follow from an owner adding members or upgrading seats partway through a cycle.

Usage credit receipts exist only for organizations that have enabled usage credits. These purchases are never folded into the subscription charge: every one is billed by itself and produces a receipt of its own. That holds for credits an owner adds, for usage bundles an owner buys, and for purchases that auto-reload makes automatically. An organization with usage credits may therefore see two receipts in one month, one paying for seats and the other for credits.

The credit note differs from the other three because it records a refund. Anthropic sends one when it refunds part of an invoice that has already been issued, and the note references that original invoice. One such case is the tax on an invoice, refunded after the organization has been marked tax-exempt.